# Briefing: what may enter an ai-governance-legal practice profile

Anthropic's `ai-governance-legal` plugin builds its practice profile, a CLAUDE.md configuration file, through the `cold-start-interview` skill. Four of the skill's rules govern the material that goes into it.

**Permitted inputs.** The profile is built fresh from two things: the user's typed answers and documents that the user explicitly shares. Claude is told not to read the user's personal Claude history, unrelated conversations or home-directory CLAUDE.md, and not to fill gaps from prior sessions or user memory. Even a relevant detail in the current conversation, such as a company name mentioned earlier, calls for a question before it is used.

**Documents before typing.** The skill treats playbooks, escalation matrices, style guides, handbooks, company descriptions, jurisdiction lists and matter portfolios as probably written down already. Claude asks for a link or paste first. "Paste a link or a doc, or give me the short version" is the default wording whenever an answer would exceed a sentence.

**File access.** Install scope affects which files can be read. If the working directory is inside a project, Claude warns once, before the orientation, that the plugin may be project-scoped and able to read only that directory. The user confirms whether to continue, which means moving files into the folder, or to pause and reinstall user-scoped following QUICKSTART.md. No check is shown when the working directory is the home directory.

**Legal facts.** Statute numbers, rule citations, case names, deadlines, thresholds, jurisdictions and registration numbers stated by the user are sanity-checked, where that is possible, before being written. Conflicts are put to the user for confirmation with the tag `[premise flagged — verify]`, because an error in CLAUDE.md would carry into every future output.